**Q: A colleague told me the Zoom AI Services API is tiny right now, basically just Scribe. Is that accurate?**

Your colleague is right, going by the AI Services reference in the Zoom plugin, a partner-built Claude plugin in Anthropic's knowledge-work-plugins repository. That reference says the current OpenAPI surface is Scribe-focused and counts 6 endpoint operations, 4 path templates and 1 tag. The single tag is Scribe, and all 6 operations fall under it. These are the four path templates:

```
/aiservices/scribe/jobs
/aiservices/scribe/jobs/{jobId}
/aiservices/scribe/jobs/{jobId}/files
/aiservices/scribe/transcribe
```

Operations outnumber paths because two paths accept two methods each: `/aiservices/scribe/jobs` takes GET and POST, and `/aiservices/scribe/jobs/{jobId}` takes GET and DELETE.